Staff at a funeral home use a scheduling assistant built on Claude Sonnet 5.6, and the owner wants a calm, formal sentence before each calendar lookup. The developer's first attempt rewrites Claude's remarks in application code after they arrive.

Prompting handles this earlier. In the Claude Messages API, Claude often writes a short comment before it calls a tool (a function the application defines), and two things guide the style and content of that comment: the system prompt, and `<examples>` included in the prompts. The developer can combine them:

```text
Before checking the calendar, write one quiet, formal sentence.

<examples>
One moment, please, while I review the available times.
</examples>
```

This is guidance on tone and content. Claude might still phrase its explanations in various ways, so the application should treat them as ordinary assistant text and avoid depending on a specific format.